Moving streaming code from `client.Messages` to `client.Beta.Messages` in the Claude API C# SDK also changes the class that collects events. Non-beta code that handles events and wants the final message gathers them with `MessageContentAggregator`. When the stream originates from the beta messages client, the collector to choose instead is `BetaMessageContentAggregator`.